**Q: Give me the Owner's checklist for a new Claude Enterprise MCP tunnel, start to finish.**

Once your organization has access to MCP tunnels, an Owner or Primary Owner does five things in claude.ai:

1. Go to **Organization settings > Tunnels**, click **Create tunnel**, and enter a name. It can't be changed later.
2. On the tunnel's page, click **Create connect token** and copy the token.
3. Copy the **Tunnel ID** (it starts with `tnl_`) and the **Domain** (like `abc123.tunnel.anthropic.com`).
4. Click **Create setup token**, unless the engineer uses their own certificates.
5. Give the engineer the ID and domain, and send the tokens through the organization's secrets manager.

Each token is shown once. A client with the connect token can receive any request for the tunnel, and a setup token's holder can add or revoke a certificate authority on it.